**Q: Reviewing a pull request that replaces `fallbacks=[{"model": "claude-opus-4-8"}]` with the string `"default"`. Nothing else changed, and the betas list still says `server-side-fallback-2026-06-01`. Approve?**

Not yet, because the beta value has to change too. On the Claude API, `fallbacks` is the beta parameter that makes the server retry a refused request, for example on `claude-fable-5-2`, with another model in the same call. The June value, `server-side-fallback-2026-06-01`, supports only the array form, which is what the old code used. The scalar form `fallbacks: "default"` needs `server-side-fallback-2026-07-01`.

Ask the author to update the list in the Python call to `client.beta.messages.create(...)`:

```python
betas=["server-side-fallback-2026-07-01"]
```

The July value also accepts the array form, so reverting to an explicit model list later requires no second edit.